A user may be told that Claude is unable to respond, visit status.claude.com, and find nothing listed. That outcome is expected when the cause is ordinary load management under heavy demand, since this is not counted as a technical problem and is never posted to the status page. The name for the situation is a capacity constraint, and it typically eases as demand shifts over the course of the day.